# Lab: a library-hours assistant on Claude Managed Agents (Python)

This lab runs one conversation on Claude Managed Agents, which is in beta (header `managed-agents-2026-04-01`); parts of it don't apply as written on Amazon Bedrock. Nothing is imported from `claude_agent_sdk`. The `Anthropic` client replaces the Claude Agent SDK's `ClaudeAgentOptions`, `ClaudeSDKClient`, `create_sdk_mcp_server` and `tool`.

```python
from anthropic import Anthropic

client = Anthropic()

agent = client.beta.agents.create(
    name="library-agent",
    model="claude-opus-5-6",
    system="You answer questions about library opening hours.",
    tools=[{
        "type": "custom",
        "name": "get_hours",
        "description": "Get opening hours for a branch.",
        "input_schema": {
            "type": "object",
            "properties": {"branch": {"type": "string"}},
            "required": ["branch"],
        },
    }],
)
environment = client.beta.environments.create(
    name="library-env",
    config={
        "type": "cloud",
        "networking": {"type": "limited", "allow_package_managers": True},
    },
)
session = client.beta.sessions.create(
    agent={"type": "agent", "id": agent.id, "version": agent.version},
    environment_id=environment.id,
)

def get_hours(branch: str) -> str:
    return f"{branch}: 9:00 to 18:00"

with client.beta.sessions.events.stream(session.id) as stream:
    client.beta.sessions.events.send(session.id, events=[{
        "type": "user.message",
        "content": [{"type": "text", "text": "When is Riverside open?"}],
    }])
    for event in stream:
        match event.type:
            case "agent.message":
                print("".join(b.text for b in event.content if b.type == "text"))
            case "agent.custom_tool_use":
                result = get_hours(**event.input)
                client.beta.sessions.events.send(session.id, events=[{
                    "type": "user.custom_tool_result",
                    "custom_tool_use_id": event.id,
                    "content": [{"type": "text", "text": result}],
                }])
            case "session.status_idle":
                if event.stop_reason and event.stop_reason.type == "end_turn":
                    break
```

**What to observe**

1. The environment is defined by a `name` and a `config`, and `environment_id` attaches it to the session.
2. Creating the session takes the place of the SDK's `query(...)` or `async with ClaudeSDKClient(...)`, yet the call carries no question. The question arrives later as a `user.message` event.
3. The stream is already open when that event goes out.
4. Your code calls `get_hours`, because Managed Agents does not dispatch custom tools. The reply is tied to the request by `custom_tool_use_id`, which holds `event.id`.
5. Only blocks of type `"text"` are joined and printed from an `agent.message`.
6. An idle status alone does not end the loop. It exits when a stop reason is present and its type is `end_turn`.